A museum's digital team built a collections browser for curators and now wants the public to register through its connector in Claude. Outside testers are lined up, and the curators still need their daily access.

In the signing in with Claude beta, the **Who can link** setting on the OAuth app's **Settings** tab in the Claude Console governs who can sign in. What to do depends on its current value:

- **Test users only:** add the test users.
- **Limited to your organization:** open the app to other people to go ahead.

The museum's app is **Limited to your organization**, which carries a risk. Opening it can stop organization members who aren't test users from signing in until Anthropic approves it. The team warns the curators about a possible interruption and picks the date with them.